A grocery-delivery company needs two weeks of session listings for a Friday retrospective, and the single request range covering them keeps failing with a 503 that mentions `retention overrides` and ends "Try again later."

On the Claude Compliance API's list endpoint for local sessions (sessions run on users' machines), this error means that a retention or data-handling setting for some session in the range could not be evaluated yet. It can last for an extended period, so waiting in place is a poor plan. Two approaches work:

1. Narrow the `created_at` window until the request succeeds. Record the range that was left out, and export it separately on a later run.
2. Retry later from the beginning, omitting the `page` parameter.

With a deadline, the first option delivers part of the data now. The second should not resume from an old token, because a token older than 24 hours can lead to skipped sessions.